If a Claude organization isn't enabled to run Claude's sessions in the cloud, it can still send requests that only remove items from a Claude Tag Bundle. Adding is where it can run into a refusal. In that case the Claude Tag API, in beta and available to Claude Enterprise organizations only, can answer `403` with `remote_sessions_not_enabled`.